Dana manages a small software team and spends her mornings copying bug reports from Claude into Linear, pasting updates into Slack, and hunting through Google Drive for specs to paste back into the chat. Connectors remove that relay work. A connector links Claude to one of her apps or services so that Claude can retrieve data there and take actions in it. With the Linear, Slack and Google Drive connectors set up, Claude can create the Linear issue, send the Slack message and search her Drive files.

Connecting comes with a warning. When Dana connects a service, she grants Claude permission to access and potentially modify data in that service, based on her account's permissions. She should connect only services that she trusts and that her workflows need.